**Reviewing access for our team. I sorted Claude Tag credentials into "can write" and "can't write" using the `read_only` field. Sound approach?**

That sort measures the wrong thing. On a Bundle credential in the Claude Tag API (beta, Claude Enterprise only), `read_only: true` tells you that this API can't update or delete the credential record itself. It makes no statement about what Claude can do when its requests carry that credential.

An `aws_sigv4` credential shows why: it's read-only simply because the API can't add that type, regardless of what the secret permits. Your two groups are really "manageable through the API" and "manageable only in claude.ai." To learn whether Claude can write, look at the permissions that the secret has at the service it authenticates to.